**Comparing the tool groups in the Buffer plugin for Claude**

The Claude Marketplace listing for Buffer, the social media planning and scheduling tool, shows 22 tools. Sorted by what they act on, they fall into six groups.

| Group | Tools |
|---|---|
| Posts | `create_post`, `edit_post`, `delete_post`, `get_post`, `list_posts` |
| Post metrics | `get_aggregated_post_metrics` |
| Account and channels | `get_account`, `get_channel`, `list_channels` |
| Ideas | `create_idea`, `list_ideas`, `list_idea_groups` |
| Post templates | `get_post_template`, `list_post_templates`, `create_post_template`, `update_post_template`, `delete_post_template` |
| Tags | `get_tag`, `list_tags`, `create_tag`, `update_tag`, `delete_tag` |

Post templates and tags have matching sets of five tools, one each for get, list, create, update and delete. Posts also have five, but the tool for changing one is named `edit_post`, whereas the template and tag equivalents are `update_post_template` and `update_tag`. The account and channel group consists only of get and list tools, and the ideas group has one create tool and two list tools.

Metrics make up the smallest group, with one tool. With Buffer connected, a user can ask Claude to check what is performing in terms of reactions, comments and reach. Those figures can be viewed across channels and date ranges, or one post at a time.